**Q: Snippets only get me so far. I want a complete Claude plus Apple Foundation Models project to compare against my broken setup. Where would that be?**

Head to https://github.com/anthropics/ClaudeForFoundationModels. That GitHub repository holds a runnable example for Claude for Foundation Models, the beta Swift package connecting Claude to Apple's framework. The package's source is there too, along with the issue tracker in case the fault turns out to be a bug in the package. The same repository is what you add as a dependency:

```swift
dependencies: [
  .package(url: "https://github.com/anthropics/ClaudeForFoundationModels.git", from: "0.1.0")
]
```

The package requires Xcode 27 (beta) and iOS 27, macOS 27, visionOS 27 or watchOS 27, all in beta.